**Is a session-level `model` override in Claude Managed Agents merged with the agent's model settings? I only want to change the model ID for one run and keep the rest.**

It isn't a merge. A per-session `model` override, supplied when a session is created, replaces the agent's `model` object in full, and the agent's own `effort` is not carried over. Suppose the agent stores:

```json
{"id": "claude-opus-5-6", "effort": "high"}
```

and the session's override is:

```json
{"id": "claude-opus-5-5"}
```

That session runs at the default effort level of `claude-opus-5-5`, because the override has no `effort`. The agent's `high` setting doesn't apply to it. Write the override as a complete `model` object and repeat `effort` in it whenever you want a particular level. The override affects that session only.